**Decision guide: who reviews what under "trust but verify"**

Fiona Fung, who directs engineering for Claude Code and Claude Cowork, said at Code w/ Claude SF 2026 that verification, code review and security had become her team's bottlenecks. Writing code, writing tests and refactoring rarely held the team back anymore, although waterfall and agile had both been built around engineering bandwidth as the costly part of building applications. The team used Code Review heavily and divided the work under a norm of "trust but verify."

**If the work is style or linting, pull request (PR) feedback requests, catching and fixing bugs before a full commit, or adding tests,** Claude handled it.

**If the change calls for legal review,** Fung said she always wanted her legal partner involved in risk tolerance.

**If the code touches trust boundaries or is security-sensitive,** she wanted the domain experts.

**If the question is one of product sense and taste,** product managers and designers needed to be involved.

**If the models have improved since the split was drawn,** evaluate it again. Fung advised continual evaluation, because the right balance of trust versus verify will keep changing as models improve. In her words, "What you need humans for today might look different with the next model."

The question of where human expertise is still needed also shaped the profiles she sought for the Claude Code engineering team. She indexed heavily on creative builders with product sense and on engineers with deep systems expertise, and less on raw throughput, which she said the models handle. On joining, she noticed that the team was missing experts with systems backgrounds, and it needed them when building Claude Code on the Web to ensure Claude could run everywhere.